Search Console Skills - Automations.app is a plugin listed in the Claude marketplace. It is made by Automations.app and appears under two categories, Marketing and Websites. The listing gives its developer tier as Verified, a label for plugins that come from developers whose identity Anthropic has verified. The plugin is described as a set of 12 advanced Search Console skills for SEO (search engine optimization) operations.